Monthly API credits are credits for the Claude API that come with certain Claude subscription plans each month. Three plans include them: Claude Max, Ultra and Team. On the Team plan, Anthropic's paid chat plan built for teams, monthly API credits are listed among the features available with Standard seats.